A pottery marketplace generates product descriptions with Claude through a streamed request in Ruby. To store each description, the developer appends every piece to a string, but that string says nothing about how many tokens the reply used, and it is not the message with its content blocks.

The Anthropic Ruby SDK builds the complete message for him. `stream.accumulated_message` waits until the stream has ended and returns the message. Its `usage` holds the final usage, and its `content` holds the content blocks, the parts that make up the reply.

```ruby
stream = client.messages.stream(
  model: :"claude-opus-5-6",
  max_tokens: 64000,
  messages: [{ role: "user", content: "Describe a blue stoneware mug" }]
)

message = stream.accumulated_message
puts message.usage.output_tokens
message.content.each { |block| puts block.type }
```

If the pieces should also be displayed, `stream.text` must be called before `stream.accumulated_message`, since it yields nothing once the stream is consumed.